If your executor model rejects forced tool use, or your request relies on manual extended thinking, `tool_choice` cannot compel a consultation through the Claude API's beta advisor tool. What remains is asking for the call in the prompt and then tracking how frequently the executor complies, because asking carries no guarantee. The technique depends on the model family. With an Opus executor, apply the guidance titled "Increasing advisor calls on Opus executors"; with any other executor, use the reminder message known as the mid-conversation nudge.